**Choosing a settings file by audience in Claude Code**

Decide who needs an environment variable, and the right Claude Code settings file follows. When a whole organization needs it, an admin deploys it through managed settings. When every contributor to one project needs it, add it under `env` in `.claude/settings.json`, the file kept in source control with the project. A variable meant for you alone, wherever you happen to be working, goes in `~/.claude/settings.json`.